Attach Bundle, a beta endpoint in the Claude Tag part of the Claude API, attaches a Bundle to a Slack channel or a Slack workspace, with one exclusion among Slack conversations. A group direct message takes no Bundle. A request to `POST /v1/organizations/claude_tag/bundles/{bundle_id}/targets` that tries to attach a Bundle to a group direct message returns HTTP status 400.